An auction house generates lot descriptions with `claude-opus-5-6` and a provenance lookup tool, all from Go. Its developer wants to check each intermediate reply against house style and tweak the following request when something looks off, but the current code calls `RunToCompletion()` and receives only the final message.

The Claude API Go SDK's tool runner (`BetaToolRunner`, a beta feature that runs the tool use loop automatically) allows this without a rewrite. To inspect or validate, step the runner and read each message, using either `NextMessage()` for step-by-step iteration or the `All()` iterator for processing each message in the conversation. To change what is sent afterwards, use the runner's public `Params` field, which lets you adjust the next request. The style check goes between steps, and any correction is made through `Params`.